**Q: I've always had the model fill in every argument for a tool. Any reason to do it differently for one that sends money?**

Yes, when it's a custom tool that takes a risky step in Claude Managed Agents with async tools, the beta feature where tool calls come from the agent's scripts. Take the step's values from your own records and keep what the agent supplies to a minimum.

A refund tool shows the pattern. It accepts only the refund's ID, and your code looks up the payee. The agent can point at a refund, but it has no field through which to name who gets paid. Treat approvals the same way: fill those records from the approver, not from anything the agent sends, and check them in the code that performs the refund.